Dana manages six sales reps and has two worries about letting them look up prospects through Claude. A rep might burn through the team's allowance without noticing, or a prospect might receive a message that nobody approved.

The Lusha plugin for Claude addresses both. Lusha is a business contacts database, and revealing a contact through the plugin uses Lusha credits. The user sees the cost of each reveal before spending a credit, so a rep who asks for a buyer's direct dial can check the price first and decide whether to go ahead.

On the second worry, Lusha does not send messages, and it does not add anyone to sequences, the scheduled series of outreach messages that sales teams run. The plugin supplies emails, phone numbers and company details, and Dana's reps handle the outreach elsewhere.